**We set `chatAdvancedFileAnalysisEnabled` to `false`, yet Claude is still running code on attachments in Chat. How do we really switch it off?**

Unified Claude is overriding that setting. It's on by default in current versions of Claude Desktop on third-party (3P), and on a device that can run Claude's virtual machine it turns on advanced file analysis (Chat's sandboxed code execution) even where `chatAdvancedFileAnalysisEnabled` is `false`.

To disable the feature, add `"Bash"` to `disabledBuiltinTools`. This works because advanced file analysis uses the same shell tool as a task's sandbox. The entry reaches beyond Chat, though: with it, Claude also can't run commands with its shell tool in tasks or Code sessions, including tasks that users start from the home screen.